On a PHP job board, Claude polishes listings before they go live. The developer wants employers to see their original text whenever that step fails, whether the network dropped or the Claude API rejected the call, and she has started drafting separate checks for each status code.

One `catch` covers both cases. The Anthropic PHP SDK throws a subclass of `Anthropic\Core\Exceptions\APIException` when it is unable to connect to the API, and also when the API answers with a 4xx or 5xx error response. Catching the parent class handles them all:

```php
use Anthropic\Core\Exceptions\APIException;

try {
    $message = $client->messages->create(
        maxTokens: 1024,
        messages: [['role' => 'user', 'content' => $listing]],
        model: Model::CLAUDE_OPUS_5_6,
    );
} catch (APIException $e) {
    // fall back to the employer's original text
}
```